The `tool_runner()` method of the Anthropic Ruby SDK is a beta feature, and its full call path is `client.beta.messages.tool_runner()`, where `client` is an `Anthropic::Client`. It is distinct from the Agent SDK, which is not yet available for Ruby. A Ruby project can therefore use the Claude API and the beta tool runner, but it cannot plan around a Ruby version of the Agent SDK.